**Q: My remote MCP server's login works in claude.ai. Do Claude Desktop, mobile and the other apps each have their own auth rules I need to build for?**

A: No, the rules are shared. One authentication infrastructure sits behind claude.ai, Claude Desktop, Claude mobile, Claude Code, and Cowork, so Claude's authentication requirements for remote MCP servers hold across all five. You meet one set of requirements for OAuth, static credentials, or no authentication instead of five separate ones. One detail within that set does name a specific product: Claude Code's OAuth loopback redirect needs your server to match `localhost` as well as `127.0.0.1` regardless of port.